**Q: I'm new to the Compliance API and just saw an activity called `org_taint_added`. That sounds alarming. What is a "taint"?**

A taint is a compliance marker attached to an organization. One example is the marker that records the organization's HIPAA configuration. The Compliance API's activity feed, which you read with `GET /v1/compliance/activities`, logs `org_taint_added` when such a marker is added to an organization and `org_taint_removed` when one is removed.

To list both kinds of event, filter on the two types:

```http
GET /v1/compliance/activities?activity_types[]=org_taint_added&activity_types[]=org_taint_removed
```

A page can hold fewer than `limit` activities while `has_more` is `true`, so keep paging until `has_more` is `false`.